A property-management firm has several environments in self-hosted Claude Managed Agents for its maintenance-ticket agents. After restoring a database backup, the operator wants an inventory of the credentials that workers can now log in with, because the restored state may differ from yesterday's.

Those credentials are environment keys, and `cma-server-admin list-keys` prints them for the environment that it is given. The operator gets the environment IDs from `ant beta:environments list`, then runs this from the old release archive's top directory, once per ID, passing the ID as `-env`:

```bash
echo "$ANTHROPIC_API_KEY" | ./cma-server-admin list-keys \
  -base-url http://127.0.0.1:8400 -env env_01595EKxaaTTGwwY3kyXdtbs \
  -key-file - -all
```

The output matters because a restore revives keys revoked after the backup and drops keys created after it. Covering every environment shows which keys to revoke again and which are missing.